For lookups on EVM (Ethereum Virtual Machine) networks such as Ethereum, Base and Polygon, Claude can draw on a set of nine listed tools. Six have names of the "get" form: `evm_get_balance`, `evm_get_block`, `evm_get_transaction`, `evm_get_receipt`, `evm_get_logs` and `evm_get_token_info`. Two contain "call", namely `evm_call` and `evm_call_contract`, and the ninth is `evm_estimate_gas`. All nine belong to BlockchainQuery, the Claude marketplace plugin provided by the Pocket Network Foundation.